Programmatic tool calling, in which code in Claude's sandbox calls a request's other tools, needs `code_execution_20260120` or a later version of the Claude API code execution tool. REPL state persistence has the same minimum version. Claude Haiku 4.5 is the exception among supported models. It accepts `code_execution_20260120` and `code_execution_20260521`, but neither feature is available on it, and both versions behave like `code_execution_20250825` there, offering Bash commands and file operations.